Having settled on `mcp-tunnel-3` for a second link between Claude and a beekeeping co-op's harvest records, a developer lists what else needs a decision: a namespace, a name for the certificates, and a folder to work in. Her terminal is still in the folder of the first install.

On Helm, a new install of the Claude Enterprise MCP tunnel stack uses its name in three places. She gives it to the release and to the namespace, and the Secret for the certificates takes that name too. All three become `mcp-tunnel-3`.

The folder does need to change. She should create a new directory and work there, so that the existing install keeps its own `values.yaml` and `rendered.yaml`. In setup and in later commands, `mcp-tunnel-3` replaces `mcp-tunnel` for the new install only.